Two ecologists at different institutions compare notes over coffee. One lost access to his desktop research app in mid-December, while the other kept working in the same app into the new year. He suspects that something went wrong with his account.

The difference matches the closing schedule of the Claude Science desktop app, whose access ended on a date set by the plan:

* **Pro, Max, Ultra and Team plans**: December 16, 2026
* **Enterprise plans**: January 8, 2027

He was on a Max plan, so his access ended on December 16, 2026. His colleague's institution was on an Enterprise plan, so hers ended on January 8, 2027. Claude Science is now in Claude. Their saved work won't be deleted, but it won't move automatically, and each of them adds it at claude.ai/move-claude-science.